**The "Holds" outcome of a fold**

In the fold step of Anthropic's single-agent-loop-kit, the agent doing the work only recommends an outcome, and the person makes the call. A fold turns a subagent into a skill and tools in the main agent. If the fold holds, the recommendation is to keep it. Once the person agrees, the subagent and its prompt are deleted. This deletion needs no new eval run, because the subagent's route already left the router when the fold was wired in, so what is removed is code no model could reach.